**Retrospective: moving prompt iteration out of the script and into Console**

*What happened.* Our first agent on Claude Managed Agents (beta) drafts replies to issue reports. We began by editing the system prompt inside a script and rerunning that script after every change. Partway through, Marek opened the agent builder in the Claude Console, a visual interface for creating, configuring and testing an agent before any code is written, and we finished the design there.

*What changed.* The builder has an inline session runner. After configuring the agent, Marek started a test session from the page he was already on, typed messages to the agent and watched the event stream. He needed no test script and no second page. We had two open questions: whether the system prompt produced the tone we wanted, and whether our tool selection led to the behavior we expected. A test session in the inline runner is the quickest way to check both, so each revision got one.

*How we returned to code.* Console is where the agent takes shape, and the working agent then runs from our own code through the API. There are two routes back:

- While an agent is being configured, Console displays the equivalent API request, which can be copied into code once the configuration is satisfactory.
- Once the agent works as expected, its agent ID and the environment ID can be copied from Console and referenced when creating sessions.

We took the second route.

*Next time.* New agents start in the Console builder, and application code follows once test sessions show the expected behavior.